**Two timings with no context**

"Nine seconds before, seven after" could come from many tasks repeated several times on the Claude API, or from one pass. The first deserves more trust than the second, and the bare figures don't reveal which applies. For that reason a before-and-after names how many tasks and how many runs produced it, and a result from a single run is marked as indicative only.